**Q: `budget_tokens` on Claude Haiku 5.5: supported?**

No. That parameter is part of manual extended thinking, the mode where you set `thinking.type` to "enabled" and supply `budget_tokens` yourself. It belongs to earlier Claude models. On Claude Opus 4.6 and Claude Sonnet 4.6 it is deprecated, and models released after those don't accept it. That rules out Claude Haiku 5.5, along with Claude Fable 5.2, Claude Opus 5.6 and Claude Sonnet 5.6. All four use adaptive thinking, in which the model chooses how much to think and the effort parameter steers it.